**The `tools` parameter in Claude Messages API calls (Python)**

`tools` is the parameter of `client.messages.create()` that enables Claude to use tools, meaning functions that the developer's code provides. Its value is a list of JSON schemas, and the schemas describe the functions Claude can call. The Python request below, from the Claude Academy course on Claude with Google Cloud's Vertex AI, passes a single schema named `get_current_datetime_schema`. Here `client` is the API client, `model` holds the model name, and `messages` is the conversation list.

```python
response = client.messages.create(
    model=model,
    max_tokens=1000,
    messages=messages,
    tools=[get_current_datetime_schema],
)
```